Which used-car ads scored badly? A dealer-software developer scrolls up and down the conversation after testing his Claude-based ad writer with `/claude-api build-eval`, looking for a list of every vehicle, its prompt and its score. He finds only short updates.

The detail lives in `report.html`, the report file that comes with the eval. (An eval is a set of input examples, a way to run the app on each and a way to grade each output.) The chat is deliberately kept brief: what was built, the number it produced, what needs his attention and a path to open. Rather than listing individual cases, prompts or per-case scores, it gives the `report.html` path with a one-line headline. One or two specific cases are named in chat only when there is a reason to look at those first. To see why a pickup-truck ad got a low grade, he opens the file.